**What an eval runner must write each round**

Someone wiring up a runner for hill-climbing a Claude-powered app has three outputs to produce per round. Results for individual cases belong in `vN/results.jsonl`, the aggregate belongs in `vN/summary.json`, and each case's transcript is saved as `vN/traces/<id>_rep<k>.json`, with `vN/` being round N's directory. The runner's job does not include the score trajectory. In `/claude-api hillclimb`, either the full or the lite report builder rebuilds `trajectory/scores.tsv` from those three outputs.